A logistics company shows a release banner on its internal tools portal, and the script behind it pulls a plugin's whole version history just to print the newest version number. A single lookup does that job. In the Plugins API, which serves Claude Enterprise organizations only, `GET /v1/organizations/plugins/{plugin_id}/versions/{version}` returns one plugin version, meaning one immutable snapshot of the plugin's files. For `{version}`, pass a version ID or the literal `latest`. The literal resolves to whichever version the plugin's `latest_version_id` identifies at the time of the request. The call needs an Enterprise Admin API key, and it requires the `read:plugins` scope. With the Python SDK:

```python
client = anthropic.Anthropic()

version = client.organization.plugins.versions.retrieve(
    "latest",
    plugin_id="plugin_01Hq3vX8kZcN2mB7pR4tY9wL",
)

print(f"id: {version.id}")
print(f"manifest_version: {version.manifest_version}")
```